**Runbook: what breaks when an app's Permissions tab changes (signing in with Claude, beta)**

The **Permissions** tab of an app that offers signing in with Claude controls which scopes the app may request, and it holds the **Offline access** setting. The related scope, `offline_access`, is the one that makes a sign-in return a refresh token. The feature is a Beta Service, and these behaviors can change.

**A requested scope isn't allowed for the app.** The symptom depends on where the request goes. A standard authorization request ends on an error page that never redirects to the app. The pushed authorization request (PAR) endpoint or the token endpoint answers `invalid_scope`. Either enable the scope on the tab or remove it from the request.

**Offline access is off, and refreshes fail.** The error is `invalid_client`, which a failed client assertion also produces, so check both causes. Once **Offline access** is on again, refresh tokens that were still valid resume working.

**Offline access went off between approval and code exchange.** If the person had approved a request with `offline_access`, exchanging the authorization code returns `unauthorized_client`. The refused code isn't spent. Restore the setting and send the same code again before it expires. When `unauthorized_client` on a code exchange has any other cause, take it to your Anthropic account team.

Two refresh errors have their fix outside the tab:

| Error on a refresh | Meaning | Action |
| --- | --- | --- |
| `invalid_scope` | The refresh named a scope that the person never approved. | Omit `scope`, or list only approved scopes. |
| `invalid_grant` | The refresh token expired or is no longer valid. | Have the person sign in again. |